# Planning a Claude Code usage report: notes for a new platform engineer

Your organization exports Claude Code telemetry over OpenTelemetry, and you've been asked for a monthly usage report. Three kinds of data cover consumption, output and surface.

## Consumption

Build this part on `claude_code.token.usage`. The available breakdowns are token `type`, user, team, model, `skill.name`, `plugin.name` and `agent.name`. A team lead might want the view by team, while the person maintaining a plugin will care about the split on `plugin.name`.

## Output

For productivity, chart `claude_code.lines_of_code.count`, which follows code additions and removals and can be shown per model. Next to it, place `claude_code.commit.count` and `claude_code.pull_request.count`. Those two help readers understand how Claude Code affects development workflows.

## Surface

Readers often ask whether activity comes from the terminal or the desktop app. The `app.entrypoint` attribute answers that, and it is added to metrics and events once `OTEL_METRICS_INCLUDE_ENTRYPOINT=true` is set. Map the values to report labels like this:

| Report label | `app.entrypoint` values |
| - | - |
| Interactive CLI | `cli` |
| Claude Desktop Code tab | `claude-desktop`, `claude-desktop-3p`, `remote_desktop` |

The Code tab row needs all three values. A filter on `claude-desktop` alone leaves out sessions reported as `claude-desktop-3p` or `remote_desktop`, which belong to the same group.